Approval for Linked billing begins on the developer's side: a back-end route starts it, and the button's `href` names that route. A team wiring up Claude Platform OAuth (beta, so details may change) therefore points its "Link your Claude organization" button at its own server. The opening tag in Anthropic's sample shows where the route goes:

```html
<a class="claude-button" href="/claude/billing/link">
```

Here the stand-in for the team's route is `/claude/billing/link`.